# Design note: capability, style, and credentials in Claude Tag

Claude Tag separates what Claude is able to do in a Slack channel from the manner in which it works. Of its four layers, connectors and plugins (with the skills they bundle) settle what Claude can do. Custom instructions and channel memory shape how it does it. The layers also differ in who may touch them.

**Connectors** name the systems Claude can reach, such as Datadog, GitHub, Drive, or the organization's own APIs, together with the credentials for each. An Owner or Claude Tag admin manages them under **Claude's access**, on the **Claude's connectors** tab and in bundles. A channel manager has a narrower route: the Configure page of a channel assigned to them.

**Plugins and skills** are also configured by an Owner or Claude Tag admin, with one opening for members. A channel member can add a plugin to their channel, and an admin can close that opening by restricting editing.

**Channel memory** is open to everyone in the channel. It consists of facts Claude saves while working there, and a member changes it by telling Claude. Custom instructions take precedence over it, so a rule that must hold against later remarks in the channel belongs in instructions.

One path sits outside the channel's connectors. Claude can use a person's personal connectors in a channel for that person's own tasks, once that person allows it. The permissions in effect are then the user's, and the record of the work carries the user's name.